The Anthropic SDKs ship with beta support for Managed Agents, the Claude Platform feature built around agents, sessions and environments. That support covers the `/v1/agents`, `/v1/sessions` and `/v1/environments` endpoints along with related resources. Searching an SDK repository for `BetaManagedAgents`, `beta.agents` or `beta.sessions`, or the language's equivalent namespace, locates the bindings.